# Porting checklist: moving a workspace-based security layout to Google Cloud

Teams that already run Claude Managed Agents often isolate their agents with workspaces. Before reusing that layout on Claude Models on Google Cloud (Anthropic managed), where Managed Agents is in beta, work through these checks.

**1. Write down what isolates each workload today.** The general Managed Agents pattern gives each trust level its own workspace and limits each workload to a single one. The preferred limit is a Workload Identity Federation rule enabled only in that workspace. Where that isn't possible, an API key scoped to the workspace does the job. A workload with access to several workspaces can act in any of them.

**2. Identify what grants access on the new platform.** On Claude Models on Google Cloud (Anthropic managed), access is governed by Google Cloud IAM. A role applies to every workspace in the Google Cloud project.

**3. Redraw each boundary at the project level.** Since roles span all of a project's workspaces, every line that separated trust levels between workspaces has to become a line between Google Cloud projects.

| Existing layout | Layout on Google Cloud |
| --- | --- |
| Workspace for an agent that changes order records | Google Cloud project A |
| Workspace for an agent that reads public webpages | Google Cloud project B |

**4. Place the vaults as well.** A vault stores the credentials that sessions use. Vaults follow the same rule as workloads: two vaults with different trust levels go in two Google Cloud projects. In the table above, the vault with the order system's key goes in project A. If it sat in any workspace of project B, the IAM roles in project B would apply to that workspace too.